client-onboarding is a skill in the Paperform plugin for Claude that sets up a client onboarding flow spanning three products: Paperform, Stepper and Papersign. The flow has three parts. There is an intake form, a workflow that records each new client in another app, and an agreement that is sent for signature.